A junior developer at a publishing house, Tomás, wants to fetch a stored file through the Claude API. His first attempt puts the file's name, `chapter3.pdf`, into a query string after a question mark, and he cannot work out why nothing comes back as he expects.

Download File, an endpoint of the beta Files API, identifies the file in the URL path itself. The route is `GET /v1/files/{file_id}/content`, and it has exactly one path parameter: `file_id`, a string holding the ID of the File. Tomás should set that ID in a variable and place it between `/files/` and `/content`:

```bash
curl https://api.anthropic.com/v1/files/$FILE_ID/content \
    -H 'anthropic-version: 2026-10-21' \
    -H "Authorization: Bearer $ANTHROPIC_API_KEY"
```

Here `$FILE_ID` stands for the file's ID, which is the value the parameter expects.